# How to create a federation rule with curl in the Claude API

A federation rule in the Claude API binds an external OIDC identity to Anthropic. When a verified JWT satisfies the rule's conditions, an OAuth access token is minted for the rule's target. You create a rule with the beta endpoint `POST /v1/organizations/federation_rules`.

**1. Get the right token.** The call needs an OAuth access token with the `org:admin` scope, obtained from `ant auth login --scope org:admin` or from a workload identity federation rule. Admin API keys are not accepted. The command below assumes the token is in a shell variable named `ORG_ADMIN_TOKEN`.

**2. Collect the tagged IDs.** In this example the issuer ID starts with `fdis_`, the service account ID with `svac_` and the workspace ID with `wrkspc_`. The issuer and the service account must already exist in your organization.

**3. Send the request** with three headers and a JSON body:

```bash
curl https://api.anthropic.com/v1/organizations/federation_rules \
    -H 'Content-Type: application/json' \
    -H 'anthropic-version: 2026-10-21' \
    -H "Authorization: Bearer $ORG_ADMIN_TOKEN" \
    -d '{
          "issuer_id": "fdis_01SDCCSbTxrXDpWc1phhtcfK",
          "match": {
            "claims": {
              "event_name": "push",
              "ref": "refs/heads/main",
              "repository_id": "123456789",
              "repository_owner_id": "987654321"
            }
          },
          "name": "prod-deploy-pipeline",
          "oauth_scope": "workspace:developer",
          "target": {
            "service_account_id": "svac_01SDCCSbTxrXDpWc1phhtcfK",
            "type": "service_account"
          },
          "workspace_id": "wrkspc_01AbCdEfGhJkLmNpQrStUvWx"
        }'
```

The `match.claims` map narrows which JWTs qualify. Here a token must carry `event_name` equal to `push`, `ref` equal to `refs/heads/main`, and the given `repository_id` and `repository_owner_id`. All four values are JSON strings, including the two IDs made of digits.

**4. Record the new rule's ID.** The created rule comes back with an `id` that begins with `fdrl_`, such as `fdrl_01SDCCSbTxrXDpWc1phhtcfK`.